A hospital network's in-house counsel, Grace, has an active employment dispute on her list, and nobody has yet told the managers involved to keep their records. She needs the first notice drafted and tracked.

In the `litigation-legal` plugin of Anthropic's anthropics/claude-for-legal repository, first issuance of a legal hold is the `--issue` mode of the `/legal-hold` skill. That mode is required when the log shows `legal_hold.issued == false` and the matter is active or reasonably anticipated, which describes Grace's dispute.

```
/legal-hold [slug] --issue
```

The skill tells Claude to capture the scope, the custodians (named people likely to hold responsive material), the date range and the systems. Claude is then to draft `legal-hold-v1.docx`, update the `legal_hold` fields, append a history entry, and set `next_refresh`. The default for `next_refresh` is six months out.